**Case-insensitive Python patterns, up to 200 characters**

When a Claude API response shows Claude hunting for a tool with an expression such as `get_.*_data` instead of a plain-language phrase, the request is using pattern-based tool discovery. These expressions follow Python `re.search()` syntax. Uppercase and lowercase letters match alike, so `weather` also finds a description containing "Weather", and the length ceiling is 200 characters. This behavior belongs to the regex variant of the tool search tool on Claude 4.5 and later models, declared in the `tools` array with this JSON:

```json
{ "type": "tool_search_tool_regex_20251119", "name": "tool_search_tool_regex" }
```